A message like "Progress: 3/6 steps complete" or "Progress: 2/2 research steps complete" tells a user how far a protocol or research run has advanced. Alongside these visible indicators, a saved record is kept: `waypoints/intervention_metadata.json` is to be updated every time a step finishes. Both duties are assigned to Claude by the progress-tracking requirement of the clinical-trial-protocol skill in the anthropics/healthcare repository on GitHub.